Volunteers at a community library type messy book blurbs into a catalog app written in Ruby. The maintainer wants Claude to tidy them through Amazon Bedrock and wonders whether he must assemble HTTP requests by hand. He doesn't: the Anthropic Ruby SDK has a client class for Bedrock's `bedrock-runtime` endpoint, `Anthropic::BedrockClient`.

```ruby
require "anthropic"

client = Anthropic::BedrockClient.new

message = client.messages.create(
  model: "global.anthropic.claude-opus-4-6-v1",
  max_tokens: 256,
  messages: [{role: "user", content: "Tidy this blurb: a girl find a map in attic"}]
)

puts message.content.first.text
```

The tidied blurb is read from `message.content.first.text`. The SDK version matters here. Claude Opus 4.6, like the other models numbered 4.6 or lower, doesn't support API version `2026-10-21` on Bedrock, and requests that send it can return a 400 error. Since the latest SDK defaults to that version, he installs the last major version before it and pins that version.